**Should the OpenTelemetry jars be 3.27.0 too, like the Anthropic Java SDK?**

*New to this. My Java app has never used OpenTelemetry, and I figured the versions line up.*

They don't share a number. Version 3.27.0 is the minimum for `com.anthropic:anthropic-java`. The OpenTelemetry dependencies are taken at their latest version on Maven Central. A Java application that traces the Anthropic SDK and doesn't use the OpenTelemetry SDK yet adds two of them to its build:

- `io.opentelemetry:opentelemetry-sdk`
- `io.opentelemetry:opentelemetry-exporter-logging`

Together they supply the OpenTelemetry SDK and a console exporter, which you use to print spans before connecting an observability platform. Look up the current version on Maven Central and use the latest for both. An application that already uses the OpenTelemetry SDK skips this step.